**I keep seeing "Safety Correspondence" in Enterprise Frontier Safeguards. What is it, who sees it, and will our prompts be quoted in it?**

Safety Correspondence is the collective name for three things: Safety Cases, Safety Notices, and your Safety Case Responses. It is one of the three data categories that can go into customer-owned storage under Enterprise Frontier Safeguards, which is in beta.

It has two readers, your team and Anthropic. Your prompts and responses are never part of it. Readable copies of prompts and responses belong to a separate category called Transcripts, which a Safety Case references instead of reproducing.